**One reply, two audiences, in Claude API tool use**

When Claude decides to call one of a developer's functions through the Claude API, its assistant message typically serves both a person and a program. A person can read an explanation of what Claude is doing, such as "I can help you find out the current time. Let me find that information for you". The developer's code receives directions naming the function to run and the parameters to pass. The readable explanation is the text block, the directions are the ToolUse block, and together they form a multi-block message.